**The `slch_` identifier for a channel-level setting in Claude Tag**

An identifier beginning with `slch_` marks a Slack channel set up for Claude Tag; Slack's own channel identifiers begin with `C` or `G` instead. When the Anthropic Terraform provider (public beta) reports the channel as the settings level behind `guest_policy` or as a contributor to `instructions`, it gives that `slch_` value in a single read-only string called `slack_channel_id`. The string belongs to the `slack_channel` level of the `anthropic_beta_claude_tag_slack_channel` data source, under these schema paths:

```
sources.guest_policy.slack_channel
sources.instructions.slack_channel
```